IG Group analyzed how its teams adopted Claude and found that team-wide adoption rates were significantly higher where managers actively used Claude than where teams relied solely on individual champions. Olga Pirog reported this finding in Anthropic's case study on the company. Acting on it, IG Group concentrated on training and engaging managers first, which accelerated adoption across departments.